**Delete File with curl on the Claude API**

Delete File, from the Claude API's beta reference, can be called with curl against `api.anthropic.com`. The command below deletes the file whose ID is in the shell variable `$FILE_ID`:

```bash
curl https://api.anthropic.com/v1/files/$FILE_ID \
    -X DELETE \
    -H 'anthropic-version: 2026-10-21' \
    -H "Authorization: Bearer $ANTHROPIC_API_KEY"
```

The flag `-X DELETE` sets the HTTP method, the first header gives the version, and the second sends the API key as a bearer token.